**Q: Web search, computer use and tool search all seem to have their own prompt caching quirks. What's the quirk for the text editor tool? I'm auditing our coding agent's cache setup.**

There isn't one. On the Claude API, the text editor is a standard client tool, as opposed to a server tool such as web search, and it has no special interaction with prompt caching. Bash and memory are in the same category.

Your audit only needs the general rules. Put `cache_control: {"type": "ephemeral"}` on the last tool in the `tools` array to cache every definition from the first tool through that breakpoint. Modifying tool definitions invalidates the entire cache (tools, system and messages), while changing `tool_choice` or `disable_parallel_tool_use` invalidates the messages cache.